**My outcome rubric for a Claude Managed Agents report just says "make it thorough." What should a rubric actually test?**

Test things a grader can check. The starter rubric for a competitor-pricing report covers four areas:

- **Location and format:** the output is a single `report.md` in `/mnt/session/outputs/`.
- **Sourcing:** every claim cites a source URL, prices are current as of the run date, and each row says where it was read from.
- **Structure:** a summary table has one row per competitor.
- **Completeness:** no placeholder text, TODOs or empty sections remain.

These criteria are a starting point, and you are expected to tune them for your own deliverable. The rubric travels on the `user.define_outcome` event, and the harness grades each iteration against it while the agent revises until it passes.